Someone who has to explore a dataset, write optimized SQL, build visualizations, put together an interactive dashboard and then validate the analysis before stakeholders see it can have Claude act as a collaborator on each of those jobs. Making Claude that kind of data analyst collaborator is the stated purpose of Anthropic's Data Analyst plugin, published on GitHub in anthropics/knowledge-work-plugins.